Two database roles are involved when you run `cma-server migrate` yourself to give self-hosted Claude Managed Agents servers privileges on the new risk detection tables. The role that owns the tables runs the command. The servers' role is the one that needs the privileges, and its name goes in `CMA_STORE__MIGRATE_GRANT_TO`. Restart the servers after the command. Kubernetes deployments name the servers' role in the values file under `migrate.grantTo` and apply the change. The sign that you need this fix is `lacks privileges` or `could not be checked` in the startup log.